Which Claude API traffic falls under the terms "eligible for zero data retention, restrictions apply to Covered Models" and "not eligible for HIPAA" that belong to the beta context editing feature? Two things identify it. One is the path, `/v1/messages`, and the other is the presence of `context_management` in the request. Context editing means server-side clearing of tool results and thinking blocks, and the applicable endpoint for its data handling terms is that combination: `/v1/messages` with `context_management`.